Marta runs the back office of a mid-sized furniture wholesaler. Her team already uses Claude for drafting, and she wonders whether it could also find, check and file the company's paperwork where that paperwork is kept.

The PaperOffice plugin, listed in the Claude marketplace at claude.com/marketplace/plugins/paperoffice, is aimed at this. PaperOffice calls itself "the headless DMS for Claude", where DMS means a document management system, and its tagline reads "Built for companies. Ready for AI agents." According to the listing, Claude can search, read, extract, approve, send for signing and archive documents in the user's own PaperOffice account, with that user's permissions.

To begin, Marta opens the marketplace page, selects Add to Claude, and connects her company's PaperOffice account.